The Service Specific Terms and your agreement with Anthropic, such as the Commercial Terms of Service, are the terms under which signing in with Claude is provided. The feature is a Beta Service, which means prerelease software. While the beta lasts, its endpoints, its parameters, and its behavior can change, and Anthropic warns that it might not be suitable for production use.